# Worked example: filling the prompt cache without a reply

A team builds a product assistant on the Claude Messages API (`POST /v1/messages`). Every conversation starts with the same long product manual, and the team wants that text in the prompt cache before the first question arrives.

**Step 1: write the manual as a text block.** A text content block (`TextBlockParam`) needs `type: "text"` and a `text` string that is at least 1 character long. It also accepts two optional fields, `cache_control` and `citations`.

**Step 2: mark a breakpoint.** Placing `cache_control` with `type: "ephemeral"` on the block creates a cache control breakpoint there. The optional `ttl` (time-to-live) takes `"5m"` for 5 minutes or `"1h"` for 1 hour, and falls back to `"5m"` when omitted. The team picks `"1h"`.

**Step 3: ask for no output.** With `max_tokens` set to `0`, the request populates the prompt cache and no response is generated.

The relevant fields of the request body, with a placeholder for the manual:

```json
{
  "max_tokens": 0,
  "messages": [
    {
      "role": "user",
      "content": [
        {
          "type": "text",
          "text": "<full text of the product manual>",
          "cache_control": {"type": "ephemeral", "ttl": "1h"}
        }
      ]
    }
  ]
}
```

If the assistant also needs a system prompt, the team can send it in the top-level `system` parameter, next to `max_tokens` and `messages`. Requests that should produce an answer set `max_tokens` above `0`.